If the SMTP server that carries risk detection alerts requires authentication, a self-hosted Claude Managed Agents server needs two values from its operator, since it has no default for either: an account name such as `mailer` and that account's password. Providing one without the other isn't a working setup, so supply both or skip both. The name is the `mail.username` setting (`CMA_MAIL__USERNAME`), and the password is `mail.password` (`CMA_MAIL__PASSWORD`).